**Q: Slack, Notion, Supabase plugins for Claude: what does each one do?**

All three are "Most popular" plugins in the Claude Marketplace, where a plugin connects a team's apps, data and tools to Claude. The Slack plugin sends messages, creates canvases and fetches Slack data. The Notion plugin connects a Notion workspace in order to search, update and power workflows across tools. The Supabase plugin manages databases, authentication and storage. A team that wanted Claude to post a Slack message, update something in Notion and manage a Supabase database would be using one plugin for each task.